# Design note: specify accessibility, then audit it

**Context.** This note applies guidance from the lesson "Discernment for user experience", part of Claude Academy's "AI Fluency for Builders" course, to an interface that AI will build from a written design spec.

**The risk.** AI does not get accessibility right by default. The lesson's response has two parts: state the accessibility requirements in the spec, and audit the result that AI returns.

**What the audit covers.** The lesson's Accessibility criterion names three checks for the interface to pass:

- color contrast
- screen reader
- keyboard navigation

**A neighboring criterion.** Information Hierarchy asks whether the most important information is the first thing users see. It is a separate test. An interface could pass all three accessibility checks and still bury its key content, so a review should record the two results independently.

**Sample spec lines.** For the course's clinic wait time app, a builder might write:

> The current wait time is the first thing a user sees on the screen. The interface must pass color contrast, screen reader and keyboard navigation checks.

**Questions for afterward.** The lesson asks builders to reflect on two points. One is timing: once the accessibility check is done, consider whether accessibility shaped the build from the start or was added at the end. The other is balance: consider what share of the spec says what the interface does and what share says how it should feel to use.